**Q: Status line in Claude Desktop's managed config: what's the key, and is it just a string?**

The key is `sessionStatusLine`, and its type is `object`, so a bare string is the wrong shape. Claude Desktop v4.4212.0 (2026-10-29) added it with the description "Status line". The string goes one level down, in a member called `command`.

For MDM deployment by plist or registry, use the key name `sessionStatusLine`. For a local configuration file or bootstrap remote configuration, nest the object under `appearance`, replacing the placeholder with your own command:

```json
{
  "appearance": {
    "sessionStatusLine": {
      "command": "<string>"
    }
  }
}
```